**Q: Spent an hour rechecking my payload because the Claude API answered with a 500. What did I get wrong in it?**

A 500 points away from your payload. On the Claude API, status 500 carries the error type `api_error`, and its common cause is a service issue on Anthropic's side. Problems with the format or parameters of a request are reported differently, as 400 `invalid_request_error`, and those are not retryable. The 500 is retryable, so the right move is to send the request again. If your client decides what to do by status code, put 500 `api_error` in the retry group together with 529 `overloaded_error`, which signals that the API is temporarily overloaded.